**Since adding the reminder, even rename-a-variable jobs consult the advisor. How do I spare the easy ones?**

That is the known trade-off of nudging with the Claude API's advisor tool (beta). The nudge, a user message reminding the executor model to consult the advisor model, raises the call rate, and trivially simple tasks can get pushed into a consult they don't need. For a workload that mixes simple and complex tasks, consider either adjustment:

- Raise `NUDGE_TURN`, the loop constant for the assistant turn the reminder precedes, from 2 to 3. Two-turn tasks then finish before the reminder fires.
- Send the reminder only when a task-complexity signal you already compute marks the task as hard.

```python
NUDGE_TURN = 3
```